**Tool reference: the Chatbase MCP server**

The Chatbase plugin in the Claude marketplace is an MCP server, meaning that it offers Claude named tools to call in a Chatbase workspace. Every listed tool name starts with `chatbase_`, and the names fall into groups.

Agents, the support chatbots built on Chatbase, have the largest group:

```
chatbase_list_agents
chatbase_get_agent
chatbase_create_agent
chatbase_clone_agent
chatbase_update_agent
chatbase_update_agent_styles
chatbase_update_agent_auto_retrain
chatbase_delete_agent
chatbase_get_agent_analytics
```

Knowledge sources are the links, text and Q&A from which an agent learns, and six tools cover them:

```
chatbase_create_source
chatbase_update_source
chatbase_delete_source
chatbase_list_sources
chatbase_get_source
chatbase_get_sources_summary
```

Conversations and help desk tickets have three listed tools each:

```
chatbase_search_conversations
chatbase_export_conversations
chatbase_update_conversation
chatbase_list_tickets
chatbase_create_ticket_message
chatbase_update_ticket
```

Three further tools sit outside these groups: `chatbase_whoami`, `chatbase_chat` and `chatbase_open_app`.

A single job often spans more than one group. Fixing wrong answers is an example. It begins with conversation data, since Claude can search and export both conversations and call transcripts to locate the questions that the Chatbase AI agent failed to answer. It then moves to knowledge, where Claude adds a new link, text or Q&A entry or edits an existing one. The last step returns to the agent, which is retrained on the changed material. The groups are therefore best read as stages of support work: observing what customers asked, correcting what the agent knows, managing the agent, and handling the tickets in the help desk.